Giving AI Companion or external agents a set of curated higher-level Zoom tools is the job of the `zoom-mcp` skill in a hybrid design. In the same design, provisioning, policy/configuration and scheduled ingestion jobs go to `zoom-rest-api`, and event ingestion goes to either `zoom-webhooks` or `zoom-websockets`. The Zoom plugin in Anthropic's knowledge-work-plugins repository describes this arrangement in its "APIs vs MCP Routing" guide as Pattern C, the hybrid enterprise AI architecture.